`allow_package_managers` (`allowPackageManagers` in Java and PHP, `AllowPackageManagers` in C# and Go) is a networking setting on a `limited` Claude Managed Agents (beta) environment. It opens the package manager hosts to code in the sandbox. Those hosts include every repository and path on `github.com`, `gitlab.com`, and `bitbucket.org`. Anyone can publish content on these sites, and sandbox code can upload files to them.